**Claude data export: plan availability**

Claude's data export lets a user download their own account data. It is available to individual users on the Free, Pro, Max, and Ultra plans. On Team and Enterprise plans a condition applies: a member can export their own data only after an organization Owner or Primary Owner turns the capability on. Primary Owners are a special case, because they export the whole organization's data instead.